A travel startup is building an agent that compares hotel prices across booking sites. The developer wonders why a read-only research task needs any lockdown at all.

The browser toolset in the Anthropic Python and TypeScript SDKs (beta) connects Claude to a browser through a driver, the code that operates the browser. It needs safeguards because what Claude does next depends on the pages it reads. A page, or text someone injected into it, can try three things: reaching internal services, pulling files off the host, and triggering actions that have real effects.

A guest review on a hotel listing is one place such text could sit. Before pointing the driver at anything other than a throwaway browser, the developer should add protections such as a URL policy for `navigate`, egress rules on the container, and `confirm` gating for consequential actions.